Billing and organisation administration are represented among the tools Claude can use in a Supersei sales CRM workspace. A subscription has `cancel_subscription`, a checkout has `create_billing_checkout`, and coupons and orders have `create_coupon` and `create_order`. For organisations there are `change_organisation_admin_email`, `change_organisation_plan` and `create_organisation`. Other tools, such as `add_ticket_comment`, `add_knowledge` and `add_product_feature`, sit in the same list, which belongs to the Supersei CRM connector.